**Q: Small thing, but can I get the times in Claude Code to show as 24-hour? My team is spread out and I'd honestly prefer UTC.**

Yes, from version 2.1.257 on. That Claude Code release, dated September 1, 2026, added two settings: "Time format", whose key is `timeFormat`, and `timeZone`. They affect the clock shown at the end of a turn and the timestamps in the transcript view.

The release offered four choices of format: 12-hour, 24-hour, 24-hour UTC, or a strftime pattern if you want to define the layout yourself. For your case, 24-hour UTC covers both wishes. Running `claude --version` tells you whether your installed version is recent enough.